**Design note: where Claude Compliance API data fits in AI agent security tools**

Several products built to watch or govern AI agents use the Claude Compliance API, which is available to Claude Enterprise plans and Claude Platform customers, as one of their data sources. This note sorts five of them by the role that Claude data plays.

**Joining Claude data to an endpoint view.** Neo Security already sees AI agents, Model Context Protocol (MCP) servers, and extensions on endpoints. Through the Compliance API it adds Claude Enterprise conversation content and audit log events to its console, producing a user-attributed picture of how Claude, Claude Code, and Cowork are used. Origin offers endpoint observability for agentic AI: every agent on the fleet, what it did, and where AI spend goes. The API contributes Claude Enterprise usage from claude.ai and Claude Desktop, attributed per user and folded into that same record.

**Applying controls.** Onyx Security is a control plane that provides observability, security, and governance for AI agents across SaaS, cloud, endpoint, and code. Its integration carries Onyx guardrails and the audit trail over to Claude deployments, where teams monitor usage, enforce policies, prevent data exfiltration, and meet compliance requirements. Mint Security supplies contextual runtime security for AI agents and uses the API to apply organization-specific visibility, context, and policy controls to how teams use Claude.

**Tracing root causes.** Opsin provides AI risk and agent governance for Claude Enterprise. Its context graph links identity, data, and model so that problems can be remediated at the root. Within 24 hours it surfaces data oversharing, risky user behavior, and agent sprawl.